**One of our units needs its own spend cap, different connector settings, and generally stricter rules. I assumed that means giving it a separate Claude Enterprise organization. Correct?**

That assumption is mistaken. Separate spend caps, connector settings, or a stricter posture for one unit are handled with groups and roles inside a single Claude Enterprise organization. They aren't reasons to split.

Consider Pluto, an example company with five business units, one Anthropic contract, one identity provider, and no need to keep any unit from the others' data. Pluto runs one organization. Its regulated unit, Payments & Trust, needs tighter controls than the rest and gets them through groups and permissions.

The reasons to run several organizations are separate contracts, identity providers that can't be joined into one sign-in, or required data isolation.